**Q: If I turn effort down on the Claude API, what do I lose? I'd like the savings without tanking my pass rate.**

Lowering the effort level makes requests cheaper and faster at some cost in quality. On long coding tasks in Anthropic's tests, `medium` cost about 30% to 52% less than `high`, and `low` about two thirds less. Scores fell by up to 34 points depending on task and model; on one research agent the drop was 3.3 points.

To protect the pass rate, run at lower effort first and re-run only the failed tasks at higher effort. That approach cost about 40% less than running everything at `high`, with the same or a slightly better pass rate. The price is a second attempt on the tasks that fail.